Bank accounts and INSS records are the Brazilian data sources, and SAT and IMSS records are the Mexican ones, that a person can link so that Claude can use them when answering questions about money. That makes four kinds of source, split evenly between two countries. The connector that is available for them is Belvo MCP, listed in the Claude marketplace at claude.com/marketplace/plugins/belvo.